**Q: I'm new to this. Are MCP interceptors supposed to run inside my app, next to it, or somewhere else on the network? I assumed the group would pick one.**

The group is not picking one. The Model Context Protocol (MCP) Interceptors Working Group covers three deployment models: in-process, sidecar and remote service. Its charter, dated 2026-04-21, counts demonstrated interoperability across all three as a success criterion. Interceptors, the planned MCP primitive made up of validators (pass/fail decisions) and mutators (payload transformations), are meant to be discoverable and invocable through MCP's existing JSON-RPC patterns in each of those models. The motivation is that today's sidecars, proxies and gateways are largely non-reusable and non-interoperable. This interoperability is a goal to be demonstrated; the defining proposal, SEP-1763, had Draft status in that charter.